**Q: I've used Claude Code auto mode for a while and know it pauses at 3 blocks in a row or 20 total. Does a denial count if the classifier's own request got refused, so it never judged my action?**

No, that denial isn't counted. Auto mode relies on a classifier model to review actions, and a safety check separate from auto mode can refuse the request that the classifier makes. When that happens, Claude Code adds nothing to either repeated-block threshold, neither the 3 in a row nor the 20 total.

The action is still blocked, since no verdict came back to approve it. Claude Code also doesn't list it under the **Recently blocked** tab in `/permissions`, so you won't find it there to approve.